**Q: Cache reads in our logs sit at zero across a long Claude API conversation. What should I grep for?**

Open the loop that builds each request and check two things. First, confirm that a cache breakpoint is set at all. Second, look for code that changes content from one call to the next in any of three places: earlier messages, the `system` prompt or the `tools` list. Editing, trimming and reordering all count as changes. `/claude-api latency-optimize` runs this same check when someone reports that prompt caching isn't working. It reports whether a breakpoint exists and where such a change happens, and if nothing alters earlier content, it says so.